Connecting a Microsoft Entra tenant and picking sensitivity labels to block are Owner-only actions on a Claude Enterprise plan, and the admin permission for privacy settings doesn't extend to them. The Data and privacy page in organization settings can still be delegated to someone who isn't an Owner. That is done through a custom role with the Privacy admin permission, at either the View or the Manage level.